**Q: Our developers' laptops already get Claude Code managed settings from IT. I'm now adding plugin tool locks for Claude Desktop on 3P, and I assumed the desktop app's policy sits on top. Which one wins?**

Usually the Claude Code managed settings do. The tool locks that you are adding live in `orgPluginSettings`, the Claude Desktop on 3P key that locks tool permissions on the MCP servers that plugins provide. Where Claude Code managed settings are also present, they usually win over `orgPluginSettings` unless `parentSettingsBehavior: merge` is set.

So don't assume that the desktop locks take priority on those laptops. If a lock seems to have no effect on a device that has Claude Code managed settings, check whether `parentSettingsBehavior: merge` is set.